A `PreToolUse` hook, which checks a tool call beforehand, can fail to give a decision in three ways: it can't run, it can't answer, or it times out. When one of these happens without the hook refusing the call, the Claude Agent SDK for TypeScript has issued a warning since version 0.3.325. Apps find it among the `system/informational` messages under the tag `hook_no_verdict`.